**Can I blank out a value in `external_user_details` by sending null?**

*I set a detail on a Claude API user profile by mistake and figured I'd send `null` to wipe it. Will that work?*

It won't. On the beta Update User Profile endpoint (`POST /v1/user_profiles/{user_profile_id}`), a value in `external_user_details` cannot be cleared once it is set, and `null` is rejected. What you can do is overwrite it. This parameter holds details about the entity the profile represents, as your platform states them: each field you send replaces the stored value, and fields you omit stay unchanged.

```json
{
  "external_user_details": {
    "account_status": "suspended"
  }
}
```

Check your beta headers as well. `external_user_details` is not accepted under the legacy `user-profiles-2026-03-24` and `user-profiles-2026-08-18` beta headers.